Diego, a game developer, runs two add-ons in the Claude Desktop app's Code tab: one tints the window, and the other puts messages in bubbles. With both turned on, the tint is gone.

Both add-ons are Claude Code mods, plugins that change the app's look through `$.theme.set`. Each such call replaces the whole theme. When any mod in the session calls `$.theme.set` or `$.theme.clear()`, the colors, backdrop, message style, and sound from an earlier call disappear.

Diego should use only one theme-setting mod at a time and pass every part of the theme in the same call. With `theme` holding the colors that `makeColors` returns and `style` holding the bubble settings, that call is:

```javascript
await $.theme.set({ colors: theme, style })
```

A call that includes `style` needs Claude Code v2.1.329 or later.